**US multi-region and EU support for C# on Vertex AI**

Using Claude in the Vertex EU region from C# became supported on 2026-04-10, and the US multi-region endpoint had been supported since 2026-04-03. Both additions belong to the Anthropic C# SDK's Anthropic.Vertex package: the EU region came with version 0.3.0, and the US multi-region endpoint came with version 0.2.0.